**Q: Our researchers use the Claude Science plugin in chat all day, but the `science` line in my usage breakdown looks small. Why would that be?**

Plugin use may be counted under another product. In the legacy Claude Enterprise report `GET /v1/organizations/analytics/usage_report`, the `product` value `science` is Claude Science. Use of the Claude Science plugin in chat and Cowork, however, can be reported under `chat`, `cowork` or `chat_cowork_unified` instead. The last of those is Chat and Cowork unified, meaning Cowork's features inside claude.ai chat. When you group with `group_by[]=product`, the `science` row may therefore leave out plugin activity that happened in those surfaces. Running the report requires a Claude Enterprise plan and an API key with the `read:analytics` scope.